An engineer for a quiz-night company wants a sidebar that lists the contestants in the same sequence as their video tiles. His app needs to ask the meeting what the arrangement is right now.

`GetVideoOrderList()` on `IMeetingVideoController` answers that in the Zoom Meeting SDK. It returns the current video order as an `IList<unsigned int>*`, a pointer to a list of user IDs. The Zoom plugin's example for Windows checks the pointer for null before using it, then walks the list with `GetCount()` for its length and `GetItem(i)` for each entry.

```cpp
IList<unsigned int>* orderList = videoCtrl->GetVideoOrderList();
if (orderList) {
    for (int i = 0; i < orderList->GetCount(); i++) {
        unsigned int userId = orderList->GetItem(i);
        // Process ordered user IDs
    }
}
```

Here `videoCtrl` comes from `meetingService->GetMeetingVideoController()`. Each entry is a numeric user ID, which the engineer processes inside the loop to build his sidebar.